**Q: After twenty years of sourcing, my view is that who ends up owning the tooling matters just as much as what it costs. Does the Claude for Manufacturing plugin agree?**

A: It does. The bid-comparability reference in the plugin's supplier-quote-request skill lists tooling ownership among the items every supplier bid should state, alongside the separately priced tooling itself. It gives two reasons. Who owns the tooling at the end matters as much as the price, and ownership decides whether a second source, meaning another supplier for the same part, is even possible later. Because of that, the reference has the buyer make ownership a required part of the bid format in the quote request.